**Why a Plugin stops following its marketplace's default**

Suppose an organization-owned Plugin inherits `available` as its marketplace's default, and a Claude Enterprise administrator sends `available` as the organization-wide installation setting. The value looks unchanged, yet the Plugin no longer inherits from the marketplace afterward. The cause is the write itself: using the literal `organization` as the `target` in the Plugins API's Set Plugin Installation Setting endpoint cuts off inheritance, and matching the default does not preserve it.